**Q: Newer model, breezier writing. That's my assumption, anyway. So why do testers say some Claude Fable 5.1 answers look like solid blocks of text?**

Your testers are seeing a known difference. In some cases Claude Fable 5.1 writes denser prose than Claude Fable 5 did: the sentences run longer and paragraph breaks come less often. It doesn't happen in every response.

Density is a separate matter from word choice. Claude Fable 5.1's writing has few stock phrases and little unexplained jargon, so the heaviness your testers describe is more about sentence and paragraph length. An instruction against mannered prose, meaning metaphor and flourish in place of direct statement, helps. Put it in a user message, which is preferred, or in the system prompt.